**What `TokenBroker` caches after a refresh**

`TokenBroker`, in the Zoom plugin's distributed meeting fallback reference, stores two fields once it has fetched a new token: `accessToken`, and `expiresAtMs`, computed as now plus `expires_in * 1000`. The cache entry's TTL (time to live, in seconds) is `Math.max(60, fresh.expires_in - 90)`, so it is 90 seconds shorter than the token lifetime but never under 60 seconds.

```ts
const fresh = await this.fetchToken();
const value = {
  accessToken: fresh.access_token,
  expiresAtMs: Date.now() + fresh.expires_in * 1000,
};
await this.cache.put('zoom:s2s-token', value, Math.max(60, fresh.expires_in - 90));
```